A strategy associate at a logistics firm has been asked to brief her director on what is changing in cold-chain shipping right now, and she would like a multi-agent tool to do the first pass. The research-agent demo in Anthropic's GitHub repository anthropics/claude-agent-sdk-demos has a slash command for this purpose. Its README lists it as `/market-trends <industry>`, and the command is described as researching current market trends in a specific industry or domain. She could type:

```
/market-trends cold-chain shipping
```

If she wants to read the exact prompt behind the command, the definition lives in `research-agent/.claude/commands/market-trends.md`. The demo itself is a multi-agent research system that coordinates specialized subagents and produces PDF reports with data visualizations.